Remote assist is a feature of the Zoom Cobrowse SDK that, when enabled, allows the agent to scroll the customer's page. It is configured through the `remoteAssist` setting. In the example from the Zoom plugin's get-started guide, `enable: true` switches it on, `enableCustomerConsent: true` means that the customer must approve, and `remoteAssistTypes` holds the value `'scroll_page'`.

```javascript
const settings = {
  remoteAssist: {
    enable: true,
    enableCustomerConsent: true,        // Customer must approve
    remoteAssistTypes: ['scroll_page']
  }
};
```